The ElevenLabs <> Claude cookbook is a guide kept in `third_party/ElevenLabs` of the anthropics/claude-cookbooks GitHub repository. It demonstrates how to build a low-latency voice assistant in which ElevenLabs handles the speech processing and Claude supplies the responses. The cookbook's approach is progressive: it optimizes the assistant in stages for real-time performance.